A graduate student has generated his first set of helical proteins designed from scratch and wonders which faults to look for first.

According to the Binder Gauntlet back-tests page (binder-gauntlet/backtests.md in anthropics/life-sciences), three issues recur in helical de novo binder panels. The first is having no Trp or Tyr, in which case routine concentration measurement by absorbance at 280 nm does not work. The second is labile Asn/Asp motifs (Asn-Gly, Asn-Ser, Asp-Gly, Asp-Ser) in the binding interface, a modification risk that touches binding. The third is alanine-heavy stretches that read as hydrophobic on sequence scales, since the Kyte–Doolittle scale counts alanine as hydrophobic while the surface measures do not.

For the alanine case, the page says to report both numbers and name the residues that drive the sequence figure.